Right before a Claude Managed Agents (beta) session goes idle, for any stop reason at all, it sends out a snapshot of its cumulative usage. It sends another whenever a thread is paused at a session budget (a spend cap set on the session). A dashboard fed by these snapshots updates at idle transitions, because the platform doesn't emit them on a fixed schedule. The event to handle is `session.usage`.